The list call `GET /v1/compliance/apps/sessions/remote` in the Compliance API describes cloud sessions but contains none of their conversation. Messages come from a second call per session, `GET /v1/compliance/apps/sessions/remote/{session_id}/messages`. Only Claude Enterprise organizations can use either endpoint, and the Compliance Access Key must hold the `read:compliance_user_data` scope. Every request to either one counts twice: against the shared Compliance API rate limit and against a second request budget specific to these two endpoints.